A project that holds a meeting's Claude Meetings notes can lead to automatic role grants, and the Claude Compliance API tells the recipients apart. The member whose request or Auto-join setting created the project for someone else is marked "meeting_sender", the member it was created for is "meeting_owner", and a person invited to the meeting is "meeting_invitee". These labels are values of `basis` on the `role_assignment_granted` activity returned by `GET /v1/compliance/activities`. The field dates from September 2026, and earlier automatic grants do not have it.